**Version 0.2.0 as the mudata floor for scvi-tools work**

Version 0.2.0 is the dividing line for the `mudata` package in an scvi-tools environment. Anything older than 0.2 falls in the affected range for the problem that the bio-research plugin's `environment_setup.md` calls "MuData errors". That file, part of Anthropic's knowledge-work-plugins repository, also names 0.2.0 as the minimum mudata version required for MultiVI. To clear the errors it prescribes this single command:

```bash
pip install mudata>=0.2.0
```